**My colleague says that pointing an older self-hosted Claude Managed Agents release at a migrated database could wreck it, so we should go straight to the backup. Is she right?**

Not in the case where the old release refuses the database. An old release that refuses the migrated database leaves it unchanged, so restoring your backup is still possible afterward. For that reason, when you aren't sure which method applies, try the redeploy first. If the old release accepts the database, you keep every record, whereas a restore loses everything written since the backup started. One warning applies to redeploying 0.16.x or earlier: sessions that the new release served can fail or end after the rollback and can lose their `/workspace` files.